**On-call handoff brief in Claude Cowork**

The on-call handoff brief is an Engineering use case for Claude Cowork that Claude Academy lists at roughly 10 minutes. Cowork writes up everything that happened during an engineer's on-call shift: the pages that fired, the escalations that customer support (CS) raised, and the production deploys that shipped. The brief is written before the outgoing engineer logs off, so the next person in the rotation does not start their shift blind.